**Pattern `unknown` with `blocks_removed` or `blocks_replaced`**

In the Claude API's preserved thinking diagnosis, pattern `unknown` paired with kind `blocks_removed` or `blocks_replaced` means either a shortening of the history that the API does not name more specifically, or several edits at once. It comes from the prefix check, which verifies that the conversation before a replayed `thinking` block is unchanged. The fix is the one used for truncation or compaction, such as server-side compaction, context editing, or simple compaction, which sends a summary plus the new turn and nothing older.